A bash tool lets an agent built on the Claude API run shell commands, which gives Claude broad programmatic leverage: almost any action is within reach. The cost falls on the harness, the developer's code that handles tool calls. It receives only an opaque command string, and that string has the same shape whether the command is `grep` or `git push`.